Auto mode in Claude Code, Anthropic's terminal-based coding tool, changed in two ways in version 2.1.111. It became available to Max subscribers, on the condition that they were using Claude Opus 4.7. It also stopped requiring the `--enable-auto-mode` flag, which had been needed to use the mode before that release.